**Scoping a single-agent port**

An engineering lead at a bicycle retailer, Ingrid, has to estimate how long it will take to move a one-agent returns assistant from the OpenAI Agents SDK to the Claude Agent SDK for Python. She fears a rewrite of the business logic. The port can instead proceed one primitive at a time:

| OpenAI Agents SDK | Claude Agent SDK |
|---|---|
| `@function_tool` | `@tool` |
| `Agent` | `ClaudeAgentOptions` |
| `@input_guardrail` and `@output_guardrail` | Plain pre- and post-checks |
| `Runner.run` | `ClaudeSDKClient` |

Tools written with `@tool` are bundled with `create_sdk_mcp_server`. The agent's instructions move into the system prompt. The input check becomes a function called before the loop, and the output check a function applied to `ResultMessage.result`. Most ports involve more boilerplate per tool and less everywhere else. The mapping was written against `openai-agents` 0.9.3, a pre-1.0 package whose API changes frequently, so on another version Ingrid should re-verify the `Agent`, `Runner` and `@function_tool` signatures.